**I thought the memory tool entry was just `type` and `name` with nothing to tune. Are there other options?**

There are five, all optional. In the Claude Messages API, the memory tool entry (`type: "memory_20250818"`, `name: "memory"`) also accepts `allowed_callers`, `cache_control`, `defer_loading`, `input_examples` and `strict`. `defer_loading` and `strict` are booleans, and `input_examples` is an array of maps.

`allowed_callers` is an array whose values come from a fixed set: `"direct"`, `"code_execution_20250825"`, `"code_execution_20260120"` and `"code_execution_20260521"`. An entry using it looks like this:

```json
{
  "type": "memory_20250818",
  "name": "memory",
  "allowed_callers": ["direct", "code_execution_20260521"]
}
```

If you need none of the five, the two-field form is a complete entry.